Editing the model ID to `claude-opus-5-6` won't be enough for a Google Cloud workload that reaches Claude Opus 4.5 through a regional endpoint of the Google managed offering. The same holds for Claude Opus 4.6 and 4.1 workloads. Claude Opus 5.6 is unavailable from regional endpoints of Claude Models on Google Cloud (Google managed), so the requests have to go to a multi-region or global endpoint.